Moving from activity events to actual content changes the credential you need for the Claude Compliance API. Fetching a Claude Code or Cowork session transcript, listing those sessions, opening a chat, file, or project attachment, and deleting a chat, file, or project are all content operations on Claude Enterprise data. None of them can be done with an Admin API key; each requires a Compliance Access Key with the relevant scope.